Anthropic's Enterprise AI Transformation Guide gives a second critical guideline for selecting an AI pilot: prioritize projects where failure creates minimal business disruption. In practice, the guide says to avoid selecting customer-facing applications or mission-critical processes for initial pilots. That exclusion holds regardless of the potential value such projects might offer.